**Quick one. MCP tunnel, Claude Enterprise. Is `setup` strictly one-shot, or can I rerun it to fix things?**

You can rerun it. Running setup again is one of the recognized repairs for an MCP tunnel setup in Claude Enterprise, alongside revoking an unused CA (certificate authority).

Check the network path before the rerun. Each run of the `setup` component with a setup token connects to `api.anthropic.com` on TCP 443, so that outbound rule must still be open. If your organization uses a Claude IP allowlist, Anthropic checks the egress address when setup runs, and a missing address makes setup fail with 403. An Owner or Primary Owner can add it. A forward proxy that intercepts TLS must also pass the `anthropic-beta` header unchanged on those requests.